**Reviewers who read before they respond**

A research assistant on Claude Fable 5.2 drafts literature summaries, and scientists take several minutes reading each one. The developer needs the long shared context to remain inexpensive between replies.

Claude's prompt cache discounts a request's repeated prefix for 5 minutes, or for 1 hour at a higher write price. Keep-alive requests (replays with `max_tokens: 0`, sent every 4 minutes) refresh the 5-minute version. On Claude Fable 5.1 and Claude Fable 5.2, reads cost 0.025x input. Use keep-alive there when pauses last minutes, and the 1-hour duration when pauses approach an hour and few exceed it.

On Claude Fable 5.2, keep-alive measured about 4.5% to 19% cheaper, with 10% of turns paused and with a 6-minute pause before every turn. The 1-hour cache won only with 45 minutes before every turn, by about $0.12 USD on a 5-bug-report session.